**Q: Why is there a "+ 1" in the budget someone wrote for our Claude app's eval tuning loop? We only planned 8 rounds.**

The extra one is the baseline, the run of your unchanged app that the rounds are compared against. Total spend for an eval hill-climb (change something, rerun a fixed eval, repeat) is:

```
(N + 1) × R × $X
```

N is the number of planned rounds, R is the reps (repeat runs of the eval set), and $X is the cost of one pass over the set at one rep. With 8 rounds, 2 reps and a $6 pass, the total is 9 × 2 × $6 = $108. Leaving out the baseline would have produced $96 and understated the loop.